**Why fetching Anthropic's signing keys once is not enough**

A server that downloads a customer issuer's keys at startup and never looks again can end up facing a JWT signed with a key it doesn't hold. The sign is a `kid` header value that matches nothing in the stored set. Reload the keys when that happens, and reload them regularly as well. The cause is key rotation: Anthropic rotates the keys that sign workload authorization grants for Claude Managed Agents, which are in beta with access by request.